An inventory agent built on the Claude API reasons, calls a tool, and continues within a tool loop. For as long as that loop runs, the agent's code must hold on to the reasoning portions of Claude's responses and pass them back. Outside the loop this is no longer required, though it is recommended: models that retain earlier reasoning draw on it. The portions to preserve are the thinking blocks.